Your search history isn't visible to others, even though the search project is available across your organization. A conversation there stays private until you decide to share it manually, as with any other chat with Claude. Users on Enterprise plans should also know that their organization's data retention policies govern these conversations. These rules apply to enterprise search, Claude's "Ask Your Org" project for Team and Enterprise plans.